"We already have an organization on Claude Platform on AWS. Can our customer records live there?" The question comes from the lead developer of a fleet-maintenance assistant sold to trucking companies. It calls Claude through Vertex AI today, and a Microsoft Foundry version is planned.

The records are user profiles, which attribute requests to an end customer through a `uprof_` ID. Vertex AI, Amazon Bedrock and Foundry can't create them, so they come from a separate organization:

| Requests sent through | Where profiles are created |
| --- | --- |
| Amazon Bedrock | Claude API organization, or one on Claude Platform on AWS |
| Vertex AI | Claude API organization, or one on Claude Platform on AWS |
| Microsoft Foundry | Claude API organization |

The existing organization serves Vertex AI once the Google Cloud project is linked to it. Foundry needs a Claude API organization, linked to the organization holding the Foundry resource, and covers only deployments hosted on Anthropic.